`references/tau2-bench.md` is a reference file in the eval-audit-and-sweep skill, part of Anthropic's Picking the Right Model workshop from the Code with Claude conference. It lives under `rightmodel/.claude/skills/eval-audit-and-sweep/` in the GitHub repository anthropics/cwc-workshops. The file is meant to be read together with `sweep.md` whenever the evaluation under test is Sierra's `tau2-bench`. A sweep here means running one eval across several models and inference parameters. The file makes the generic sweep guidance concrete for that harness and for the workshop demo, and it leaves the general method as it is.